**Is there a way to look at my Function lab results from inside Claude?**

Yes. Function Health has a listing on the Claude marketplace, at claude.com/marketplace/plugins/function, with an "Add to Claude" option. Its short description reads "Lab test insights, health answers, nutrition plans." The listing says that Function members can do three things with it: securely view lab test results, ask health questions, and get nutrition plans. Note the condition in that wording, which is that these abilities are described for Function members. If you are a member, your lab results are one of the things that the listing says you can view after adding Function Health to Claude, along with health questions and nutrition plans.